The server's listener for the egress gateway is a separate port, 8410 by default, on a self-hosted Claude Managed Agents server. It serves the gateway, an optional proxy placed between your sandboxes and the internet. Two properties make it sensitive: it speaks plain HTTP, and its answers carry stored credential values. In the Compose stack and the server Helm chart, only the gateway is allowed to reach it. Any other way of running the server has to enforce that limit too.